**A coworker mentioned Claude "use-case guides." Quick demos, or something deeper?**

*I assumed they were toy examples and skipped them.*

They're deeper than that. The Claude Platform use-case guides are in-depth production guides that teach you how to build common use cases with Claude. Five topics are covered:

- **Commerce agent:** shopping and merchant agents built from an open-source blueprint.
- **Legal summarization:** summarizing legal documents to extract key information and expedite research.
- **Content moderation:** techniques and best practices for content filtering and general moderation.
- **Customer support agent:** intelligent, context-aware support chatbots.
- **Ticket routing:** classifying and routing customer support tickets at scale.

If your project resembles one of these, start from the overview at https://platform.claude.com/docs/en/about-claude/use-case-guides/overview and open the matching guide.